Replacing the first exchange of a four-message `history` with a summary, while the second exchange stays intact, takes two Python SDK calls on Claude Fable 5.1. Both reuse the model, system prompt, beta headers and thinking config of the conversation. A printed zero shows that the retained turn's thinking held. The beta parameter that requests the summary from the Claude API is `compaction={"type": "summarize"}`.

```python
shared = dict(
    model="claude-fable-5-1",
    system=SYSTEM,  # unchanged from earlier requests
    betas=["compact-2026-09-04", "thinking-binding-controls-2026-08-01"],
    thinking={
        "type": "adaptive",
        "block_binding": {"prefix_mismatch_behavior": "error"},
    },
)
summary = client.beta.messages.create(
    **shared, max_tokens=16000,
    messages=history[:2], compaction={"type": "summarize"},
)
assert summary.stop_reason == "compaction"

response = client.beta.messages.create(
    **shared, max_tokens=8192,
    messages=[
        {"role": "assistant", "content": summary.content},
        *history[2:],
        {"role": "user", "content": "Pick a release day."},
    ],
)
print(len(response.input_transformations or []))
```